**Q: Claude is running my test suite in the foreground. If I background the session with `←`, does the command survive?**

Not by default. A shell command that Claude is running in the foreground stops when a Claude Code session moves to the background, and Claude may run it again there. To preserve it, press `Ctrl+B` while Claude Code is still waiting for the tool to finish. That converts it into a background command, which keeps running.

Foreground subagents have their own catch. Claude Code waits longer while one is running, and if you press `←` again to force the move, the subagents restart from the beginning. The `←` shortcut opens agent view, which is in research preview.